Procedure codes on a prior authorization request have to be validated even when no MCP connector exists to do the job. Anthropic's Prior Authorization Review skill, published in the anthropics/healthcare GitHub repository, handles this over the web: Claude is told to check each CPT/HCPCS code against the CMS Fee Schedule with WebFetch, one code after another. This sequential check is mandatory and must not be skipped. It is Step 2b in Subskill 1, which is called Intake & Assessment.